**Projects page: resolving duplicates outside the wizard**

The **Projects** page in Claude Desktop on third-party (3P) offers a second chance to handle an imported project that shares its name with an existing one. **Merge into existing** and **Keep separate** appear in a row under the duplicate project's card, and also at the top of the duplicate project's own page. These controls are meant for two cases: the import wizard never showed its **Duplicates** step, or you closed the wizard before making a choice.